Reimagining whole workflows around what AI can do, as opposed to adding AI in scattered individual use cases, is where Anthropic says the largest gains lie for an organization trying to become AI-native. Anthropic makes this case in its Enterprise AI Transformation Guide, in Chapter 05, which draws on the company's internal use of Claude and carries the title "Building an AI-first enterprise: real-world examples from Anthropic."